**Covering structure and surroundings without an overloaded prompt**

Two kinds of information help when Claude is asked to situate a chunk from a large document: how the document is structured and what comes right before the chunk. Starting chunks and immediately preceding chunks together cover these needs while keeping the prompt manageable. For target chunk 9 of nine, that can mean supplying chunks 1, 2 and 3 along with 7 and 8. This is how contextual retrieval handles large documents.